Claude Managed Agents on Amazon Bedrock can be managed with the Anthropic Terraform provider through exactly three resource types and their data sources: `anthropic_beta_bedrock_agent`, `anthropic_beta_bedrock_memory_store`, and `anthropic_beta_bedrock_memory`. No other platform offers them, and Bedrock offers nothing else from the provider. To use them, the provider block needs `aws_region`, `aws_account_id`, and the setting `platform = "bedrock"`.

```terraform
provider "anthropic" {
  platform       = "bedrock"
  aws_region     = "us-east-1"
  aws_account_id = "123456789012"
}
```